**Deleting a redundant parsing layer**

During code review, Omar notices that a teammate's invoice importer already sends `output_config` to Claude, yet still digs out the reply text, parses the JSON by hand and checks every field in a helper method.

The Anthropic Ruby SDK already does that work. When a request uses `output_config`, the parameter for structured outputs, the response is automatically parsed and validated against the model class, a subclass of `Anthropic::BaseModel`. The `Message` object exposes the result through its convenience method `parsed_output`:

```ruby
# message came from a request with output_config: {format: Invoice}
invoice = message.parsed_output

if invoice
  save(invoice)
else
  flag_for_review(message)
end
```

Omar suggests removing the helper but keeping one check. `parsed_output` returns either the parsed model instance or `nil`, so the importer needs a branch for the empty case before it calls methods on the result.